**I'd like my own logic to decide Claude Code's tool permission prompts instead of clicking through them. What should I be looking at?**

Look at the `PermissionRequest` hook, which Claude Code added in version 2.0.45. It exists to approve or deny tool permission requests automatically, using custom logic that you supply. The hook was extended in Claude Code 2.0.54, which enabled `PermissionRequest` hooks to process "always allow" suggestions and to apply permission updates. In terms of versions, basic approve-or-deny handling dates from 2.0.45, while handling of "always allow" suggestions and permission updates dates from 2.0.54.